Halfway through a past project, a bookkeeper found that a mapping needed a ledger account that did not exist, and he wants to catch that earlier this time. Step 2.5 of the tres-erp-rule-suggestions skill, in the TRES Finance plugin for Claude Code, is an account gap analysis built for this. Claude compares the accounts in the organization's chart of accounts (CoA) with what the rule engine needs, such as inventory, gain, loss and fee accounts, and flags missing accounts before any rules are designed. The skill, which creates ERP rules mapping each transaction to accounting entries, makes this a gate: "Only proceed to rule design after the CoA has all needed accounts." For the bookkeeper, any absent account appears on a list to be created first, and rule design waits until the chart is complete.